# How to download the MCP Registry catalog for an aggregator

These steps copy the server list from the Model Context Protocol (MCP) Registry into an aggregator, a service that consumes registry data and adds value on top. The registry is in preview, and breaking changes or data resets may occur before general availability.

**1. Prepare local storage.** The registry promises neither uptime nor data durability, so the results belong in your own data store. No credentials are needed: the REST API at `https://registry.modelcontextprotocol.io` is unauthenticated and read-only.

**2. Request the first page.** `GET /v0.1/servers` paginates with cursors. Pass a `limit` query parameter, and use a client that negotiates and decodes HTTP compression, as `curl --compressed` does:

```bash
curl --compressed "https://registry.modelcontextprotocol.io/v0.1/servers?limit=100"
```

The response has a `servers` array and a `metadata` object containing `count` and `nextCursor`.

**3. Follow the cursor.** Send the `nextCursor` value back as the `cursor` query parameter, and repeat for every later page:

```bash
curl --compressed "https://registry.modelcontextprotocol.io/v0.1/servers?limit=100&cursor=com.example/my-server:1.0.0"
```

**4. Handle failures patiently.** When a request fails or is rate limited, retry it with backoff. Do not restart concurrent full downloads.

**5. Schedule refreshes.** Scrape regularly but infrequently, for example once per hour, and answer user requests from the stored copy rather than crawling the full registry for each one. The same endpoint can return only servers updated since a timestamp, given in RFC 3339 date-time format through `updated_since`:

```bash
curl --compressed "https://registry.modelcontextprotocol.io/v0.1/servers?updated_since=2025-10-23T00:00:00.000Z"
```